The `limit` query parameter in Claude Platform's Rate Limits API caps how many entries one list response holds, and it accepts values from 1 to 1,000. It is optional on both the organization list endpoint and the workspace list endpoint, as is its companion parameter `page`. Both endpoints include a `next_page` field in their responses. Leaving `limit` out makes the API return every remaining entry at once, with `next_page` set to `null`.